# Code review: conditions in a Claude Approvals policy file

A pull request edits `.claude/approvals.yml`, the policy file for Claude Approvals, the GitHub check that reports who still has to approve a pull request. The check came back as **This change breaks a policy file**, and the reviewer left these comments.

**Comment 1, on this condition:**

```
"pr/opened_by = ana-acme"
```

Approvals reported "a login goes in single quotes inside a condition". Since `ana-acme` is a login, wrap it in single quotes inside the double-quoted condition:

```
"pr/opened_by = 'ana-acme'"
```

**Comment 2, on the condition for Dependabot:**

Bots follow a different form. Write `bot:` followed by the bot's name, and use no quotes around it:

```
"pr/opened_by = bot:dependabot"
```

**Comment 3, on the negated condition:**

This one was refused with "a condition has no NOT". Remove the NOT and express the same test by writing the opposite operator.

**Comment 4, on the local:**

The message here is "no local has this name". A local is a name that a policy file defines, and the definition can live in this file or in a policy file above it. Add the definition in one of those places. If you meant a login or a team, write it with no `@`.

**Review summary:**

Please address all four before merging. Approvals doesn't skip a bad line and apply the rest: one refusal is enough to make the entire policy file unusable. All of the messages are listed under **Policy files in this change** in the check's summary, and because the fault is in this pull request's copy, the fixes belong in this pull request.